**Adding a Slack workspace to Claude Tag after setup**

To bring `@Claude` into one more Slack workspace, an Owner of the Claude organization who is also a Workspace Admin (or Grid Org Admin) of that workspace opens claude.ai/admin-settings/claude-tag/channels/slack. This is the **Claude's access > Channels > Slack** page. Its **General** tab has a **Connected workspaces** list, and the control to click there is **Connect new**. The dialog takes a pairing code obtained from Slack with `@Claude connect`. After acceptance come **Next**, the dialog's other steps, and finally **Launch Claude**.